**Decision guide: choosing a forecasting path in StockPilot**

StockPilot is an inventory-management agent for an outdoor-gear retailer, used in Workshop W5 of Code with Claude 2026. Its materials are in the `agent-decomposition` folder of the anthropics/cwc-workshops repository. One of its skills, `forecasting`, explains how to produce a demand forecast for a SKU (an individual stocked product) and when to delegate that work to a subagent instead of computing it directly. The skill's description says to load it for any task involving "forecast", "how much will we sell", "next month", promos or seasonal SKUs.

Once loaded, the skill asks the agent to pick one of two paths. Path A computes the forecast through code execution. Path B spawns a forecaster subagent. The skill's reasoning is that each wrong choice has a cost: an unneeded subagent wastes turns, and skipping a needed one yields a bad number.

**Choose Path A only if every one of these is true:**
- The horizon is 14 days or less.
- The product's `is_seasonal` flag is 0.
- The product's `promo_next_month` flag is 0.
- The task makes no mention of a promo, holiday or trend change.

In that case the forecast is a simple rolling mean that the agent computes itself.

**Choose Path B if any one of these is true:**
- The horizon is longer than 14 days.
- `is_seasonal` is 1.
- `promo_next_month` is 1, or the task mentions a promo.
- Recent sales show a visible trend break.

The two lists use different logic. Path A needs all four of its conditions at once, while a single trigger is enough for Path B. A 10-day forecast for a product whose `is_seasonal` flag is 1 therefore goes to the subagent despite the short horizon.